`{"role": "system", ...}` entries appended to `messages[]` partway through a Claude API conversation are not handled as something the user wrote. A Claude model that supports these mid-conversation system messages treats the entry as an instruction with operator authority. The behavior applies only to supporting models; on the others, the fallback is a `<system-reminder>` text block in the user turn. Appending the entry also leaves the cached prompt prefix intact.